**I've got `/v1/agents` and `/v1/sessions`. Missing one?**

*Tagging API paths in our client by which data handling status they fall under. For Claude Managed Agents I came up with two.*

Add `/v1/environments`. The data handling status of Claude Managed Agents (beta) applies to three endpoints:

- `/v1/agents`
- `/v1/sessions`
- `/v1/environments`

A single tag works for all three, since they share the same status. None of them is eligible for HIPAA. They are also not eligible for zero data retention (ZDR), and the sole exception there is self-hosted Managed Agents under Legacy ZDR. That exception concerns ZDR only, so the HIPAA part of your tag stays "Not eligible" on every one of these paths.